**Q: If I turn on linked billing in Niteshift, my Anthropic commitment and credits cover everything, including the Niteshift subscription, right?**

Not everything. Linked billing is a beta feature in which you link your Claude Platform organization in Niteshift, provided Anthropic bills that organization directly, and Anthropic then bills you for the Claude usage there. For that usage you have two ways to pay: an existing Anthropic commitment, or pay as you go. Two limits apply. Some credits can't be used, so you shouldn't assume that all of yours will count. Any subscription that Niteshift charges is also billed separately from the Claude usage that Anthropic bills.